The `session.status_idled` webhook in Claude Managed Agents (beta) signals that an agent awaits input, but it might not fire for calls to async tools. With async tools, a call can wait for your answer while the session's status stays `running`. For those calls, answer them as they arrive on the session's event stream rather than waiting for the webhook.